The Anthropic VC Partner Program is the program through which Anthropic partners with venture capital (VC) firms that back fast-growing, AI-native startups. Anthropic invites a fund to apply if it is actively investing in founders who build on AI and if it wants to connect its portfolio companies, meaning the startups it has invested in, with Claude.